**Express admin setup**

Express admin setup is an optional but recommended addition to Enterprise Managed Auth for Claude connectors, available on Team and Enterprise plans. The customer's administrator clicks **Connect** in Claude's auto-connect setup and approves one consent screen. Claude then sends the issuer URL to the connector's server, which returns its tenant ID for the customer's workspace if it uses one. The flow handles identity provider-issued and Claude-issued assertions alike. Developers add it once their server meets the authorization server requirements.